**Launch Claude Tag** is the final button of Claude Tag setup at `claude.ai/admin-settings/claude-tag`. Clicking it turns Claude Tag on, and from then on Claude answers mentions in the Slack workspace that was paired. The setup page then shows **You're set**, and **Done** opens the Claude Tag admin page. Leaving the setup page before clicking the button stops short of launch: the workspace pairing is saved, but the choices made on the launch step are not.